**Q: I assumed I have to connect to a server in the MCP Inspector web app before I can remove its saved OAuth credentials. My server won't connect at all right now, so am I stuck?**

You aren't stuck, because a connection isn't required. In the MCP Inspector web client, any server with stored credentials, connected or not, has a **Clear OAuth** button on its card in the server list. There is also a **Clear OAuth** icon in the header, beside **Disconnect**. For a server that won't connect, click the button on its card. Both controls ask for confirmation and say whether the grant will also be revoked. Revocation at the authorization server happens unless the server's **Revoke tokens on clear** setting is off.